**Reading resource names in the Anthropic Terraform provider**

A type name in the beta `anthropics/anthropic` provider usually reveals what it manages and where. The names below aren't the complete set, since the Terraform Registry lists further types along with the data sources.

Most Managed Agents types carry the prefix `anthropic_beta_`. They are `anthropic_beta_agent`, `anthropic_beta_environment`, `anthropic_beta_vault`, `anthropic_beta_vault_credential`, `anthropic_beta_memory_store`, `anthropic_beta_memory` and `anthropic_beta_deployment`. The skill type, `anthropic_skill`, belongs to the same group even though its name has no `beta` in it. On the Claude API, all of these need a credential that acts in one workspace.

The longer prefix `anthropic_beta_bedrock_` marks the types for Claude Managed Agents on Amazon Bedrock: `anthropic_beta_bedrock_agent`, `anthropic_beta_bedrock_memory_store` and `anthropic_beta_bedrock_memory`. A provider block for that platform sets `platform = "bedrock"`, `aws_region` and `aws_account_id`, omits `organization_id`, and works only with the Bedrock types. The provider stops if `AWS_BEARER_TOKEN_BEDROCK` is set, and Terraform has to run as an IAM role, not an IAM user.

Organization types describe workspaces and who or what can act in them. Their names fall into small clusters:

- Workspaces and their people: `anthropic_workspace` and `anthropic_workspace_member`.
- Service accounts: `anthropic_service_account` and `anthropic_workspace_service_account`, which adds a service account to a workspace.
- Federation: `anthropic_federation_issuer`, `anthropic_federation_rule` and `anthropic_federation_rule_workspace`.
- External keys: `anthropic_external_key`.

These require an organization-level credential, such as a login with the `org:admin` scope. A login or federation profile that lacks `org:admin` can't see the service account and federation resources.